The Claude API's beta List Workspace Rate Limits endpoint can be called with curl at `api.anthropic.com`. The command below reads the workspace ID from `$WORKSPACE_ID` and passes `$ANTHROPIC_API_KEY` as a bearer token in the `Authorization` header. It also sends `anthropic-version: 2026-10-21`, a header that is optional for this endpoint.

```bash
curl https://api.anthropic.com/v1/organizations/workspaces/$WORKSPACE_ID/rate_limits \
    -H 'anthropic-version: 2026-10-21' \
    -H "Authorization: Bearer $ANTHROPIC_API_KEY"
```